A quoting coordinator starts a new chat after a week away. She has no files to attach and wants to know which customers have left her questions unanswered for too long.

The customer-inquiry-intake skill in Claude for Manufacturing covers this case. Staleness, the flag for an inquiry with no customer reply after the configured interval, is checked every time this skill or `rfq-to-quote` runs. The check reads `stale_after` from the Open work page, which is why a new chat can surface stale inquiries with nothing attached.

She may also ask when the count began. The clock starts at `questions_sent_at`. If no send was recorded for an inquiry, the clock starts at `received_at` instead, and the skill says so, which tells her that the interval was measured from the day the request arrived.